An `is None` test merges two cases in the Anthropic Python SDK: a documented response field that arrived as `null`, and one that the API never returned. For code that handles these cases differently, a second test is needed. Taking `stop_sequence` as the example, look up its name in `response.model_fields_set`: found means null, and not found means omitted.

```python
from anthropic import Anthropic

client = Anthropic()

response = client.messages.create(
    model="claude-opus-5-6",
    max_tokens=1024,
    messages=[{"role": "user", "content": "Hello"}],
)
if response.stop_sequence is None:
    was_sent = "stop_sequence" in response.model_fields_set
    print("null" if was_sent else "omitted")
```